An indie app founder started a promo video render, closed her laptop to catch a train, and now wants the finished file without generating it again.

The QuickDesign CLI (`@quickdesign/cli`) can pick up an earlier video job. Its video job commands take the provider name as an argument: `sora2`, `kling`, `seedance` or `ugc`, whichever ran the job. Hers was on Kling:

```bash
quickdesign video history kling
quickdesign video status kling <jobId>
quickdesign video wait kling <jobId> -o ./promo.mp4
```

`video history <provider> [--limit] [--status]` lists jobs for that provider. `video status <provider> <jobId>` makes a one-shot check. `video wait <provider> <jobId> [--timeout] [-o path]` resumes polling on a job started earlier and, when `-o` is given, downloads the result. Its default timeout is 30 minutes, and `--timeout` changes it.